**Change review: disabling risk detection on a Docker Compose server**

An engineer proposes switching off risk detection, the session review feature of self-hosted Claude Managed Agents, on a Docker Compose deployment. The change edits the settings file:

```yaml
risk_detection:
  serve: false
```

**Comment 1: confirm the scope.** There are two levels of off. If the goal is to stop the checks, the console handles it: click **More actions** and then **Turn off risk detection**. The edit above goes further and turns off the feature on the server too. It needs to be applied after the file is saved.

**Comment 2: the order of steps is missing.** This server has **Auto-pause** on, and two agents are currently paused by risk detection. After the server change, the console can't resume them. Any paused agent that should run again has to be resumed first.

**Comment 3: set expectations for those agents.** The pause stopped their running sessions, blocked new ones, and ended the sandboxes of all their sessions. Resuming won't restore those sandboxes.

**Comment 4: check `.env`.** On Docker Compose, a `CMA_RISK_DETECTION__SERVE` line in `.env` takes precedence over the settings file. If the line is present, this change should delete it and follow the Docker Compose restart step.

**Requested sequence:** turn off the checks in the console, resume the agents that should run, set `serve: false`, delete the `.env` line, and follow the restart step.